"Your CA was revoked" is one possible finding when an Owner compares **Certificates** on a Claude Enterprise MCP tunnel's page with the engineer's list of certificate authorities (CAs) during a leak response. Calls fail until the CA is replaced. If the leaked credential was a connect token, though, the replacement waits one step: new connect tokens are deployed first, and the engineer replaces the revoked CA right after.